**Q: Which setting decides when the very first background summary gets written in the Claude Cookbook's instant compaction class?**

That is `min_tokens_to_init`, a constructor parameter of `InstantCompactingChatSession` in the Claude Cookbook recipe "Session memory compaction" (Anthropic Python SDK). Its default is 7500. It is the number of tokens needed to trigger creation of the initial session memory, the summary that later replaces the conversation history. Unlike traditional compaction, which summarizes only when the context is full, this creation happens proactively in the background.

The check fires when no memory exists yet and the current context has reached the threshold:

```python
def _should_init_memory(self) -> bool:
    return (
        self.session_memory is None
        and self.current_context_window_tokens >= self.min_tokens_to_init
    )
```